**Q: Was working fine in Claude Desktop (Claude for Government) an hour ago. Now "Access denied", but the model's still in my list. What happened?**

The model may have been taken out of your seat tier, the tier your organization assigns to you that determines which models you get. When a model leaves your tier, it stops working immediately. Claude Desktop can then show **Access denied**, or it can tell you that a model isn't available to you.

The list you see is out of date, because the model picker picks up tier changes only when the app starts. To fix it:

1. Fully quit Claude Desktop.
2. Open it again, which refreshes the picker.
3. Select a different model.